**Automatic use for frontend work**

Frontend work is the type of task for which Claude draws on one particular plugin skill automatically, according to that plugin's README, which ties the claim to no specific model version. The skill's stated purpose is generating distinctive, production-grade interfaces that avoid generic AI aesthetics. It belongs to the Frontend Design plugin, found at `plugins/frontend-design` in Anthropic's `claude-plugins-official` repository on GitHub.